An outside attorney advising a consumer app company knows when the privacy policy last changed, but nobody has tracked when the cookie banner or the store listing was last touched.

The policy-monitor skill in the privacy-legal plugin of Anthropic's anthropics/claude-for-legal repository calls for adding fields to the practice profile, the plugin's record of the team's positions, for each commitment surface's location and last-updated date. The surfaces include consent management platforms (CMPs), app store labels, in-product consent flows and sector-specific notices. With those fields filled, the sweep checks each surface against the current policy and flags divergence in this form: "Privacy policy updated [date]. App Store label last updated [earlier date] — may not reflect the new data category. CMP last configured [date] — verify cookie purposes match the policy." The dates show the attorney which surfaces predate the latest policy update.